The owner of an auto repair shop hesitates before letting an assistant near his e-signature account. An equipment financing agreement is pending there, and he wants it read without it being edited or pushed along toward signature.

Anthropic's Small Business plugin addresses this in its contract-review skill, which is review-only in DocuSign. The skill's reference file, docusign-fetch.md, gives Claude three prohibitions for the DocuSign MCP connector. Claude is told never to call `triggerWorkflow` or any action that moves the envelope forward in the signing process. It is told never to call `updateEnvelope` to modify the document. It is also told never to call `createEnvelope`, and the stated reason is that "this skill is review-only."

The tools the file does direct Claude to use are `getEnvelopes`, which lists pending envelopes, and `getEnvelope`, which gets one envelope's details before the document is downloaded for reading.